Benjamin Torralbo, winner of the "Keep Thinking" Prize at Anthropic's Built with Opus 4.7 Claude Code hackathon with the home repair app MaestrIA, gave other builders this advice: "Eval first, features later." An eval is a test that scores the app's output against known answers. "The single most important thing I did was build an auditable 9-dimension eval against 12 real cases with ground truth recorded by my dad," he said. His father is a certified Maestro Mayor carpenter in Chiloé, Chile.